`webinar:<action>:<resource>` is the shape of the Zoom webinar OAuth scopes listed in the granular scopes reference of the Zoom plugin, part of Anthropic's knowledge-work-plugins repository. The action slot holds `read`, `write`, `update` or `delete`. Most webinar endpoints show three variants: the base scope, the same string ending in `:admin`, and the same string ending in `:master`. The "Get a webinar" endpoint illustrates all three:

```
webinar:read:webinar
webinar:read:webinar:admin
webinar:read:webinar:master
```